**Q: Will reinstalling Claude for Outlook wipe my chat history?**

No. Reinstalling the Claude for Outlook add-in leaves the history in place, and so does switching between Claude add-ins. The history is stored locally in your browser, and these actions remove it:

* **Clear all chat history from Settings.** You can do this at any time. It also deletes what Claude has learned about your writing.
* **Sign out of Claude in Outlook.** This deletes both the chat history and what Claude has learned about your writing.
* **Clear your browser data.** This clears the local store too.

These steps affect the local copy. If you sign in with a Claude account and connect directly to Anthropic, clearing history does not delete the messages or attached files that Anthropic keeps.